Tunnel creation for MCP tunnels on Claude Platform has three routes. You can create the tunnel in the Claude Console, you can create it through the API, or you can let the Helm chart's setup hook create it during install. Whichever route you pick, the result is the tunnel that links a workspace to private Model Context Protocol (MCP) servers. The feature is in research preview.